A product manager for a sales-coaching app is writing a proposal that promises a client control over who holds its Claude safety data. She asks the developer whether she can describe this as generally available on every model.

She can't. Enterprise Frontier Safeguards (EFS) for customer traffic is in beta and covers select models, through the Messages API.

On the Claude API and Claude Models on Google Cloud (Anthropic managed), the models are Claude Fable 5.2, 5.1 and 5; Claude Opus 5.6, 5.5, 5, 4.8, 4.7, 4.6 and 4.5; Claude Sonnet 5.6, 5.5, 5 and 4.6; and Claude Haiku 5.5 and 4.5. On Amazon Bedrock (bedrock-runtime) and Claude Models on Google Cloud (Google managed), the list is Claude Fable 5.2, Claude Fable 5.1 and Claude Fable 5. The proposal should state beta status and name the model.